**`jsonSchemaOutputFormat` with `client.messages.parse()`**

`jsonSchemaOutputFormat`, exported from `@anthropic-ai/sdk/helpers/json-schema` in the Anthropic TypeScript SDK, turns a raw JSON schema into an output format for Claude's structured outputs. Declare the schema object `as const`, wrap it with the helper, and set the result as `output_config.format` in `client.messages.parse()`. The parsed JSON arrives on `message.parsed_output`.

```ts
import { jsonSchemaOutputFormat } from '@anthropic-ai/sdk/helpers/json-schema';
import Anthropic from '@anthropic-ai/sdk';

const client = new Anthropic();

const NumbersResponse = {
  type: 'object',
  properties: {
    primes: { type: 'array', items: { type: 'number' } },
  },
  required: ['primes'],
} as const;

const message = await client.messages.parse({
  model: 'claude-sonnet-5-6',
  max_tokens: 1024,
  messages: [{ role: 'user', content: 'What are the first 3 prime numbers?' }],
  output_config: { format: jsonSchemaOutputFormat(NumbersResponse) },
});

console.log(message.parsed_output?.primes); // [2, 3, 5]
```